Samir, an IT administrator, is drafting the network allowlist for developers who launch Claude Code through the sandbox runtime (`@anthropic-ai/sandbox-runtime`, a beta research preview that denies network access by default). His company uses a third-party model provider, so he planned to list only that provider's endpoint.

The list needs more. Sessions must reach `api.anthropic.com` or the configured provider's endpoint. OAuth sign-in and token refresh require `claude.ai` and `platform.claude.com`.

Even with a third-party provider, Samir should leave `api.anthropic.com` on the list alongside the provider's endpoint. Claude Code's WebFetch tool runs a domain safety check that calls that address by default. The exception is when `skipWebFetchPreflight: true` is set, in which case the check no longer makes that call.